Henrik coordinates discharge planning at a rehabilitation center and wants to group each ward's ongoing work with Claude in one place. His center's Claude Enterprise organization has activated HIPAA compliance and accepted Anthropic's Business Associate Agreement (BAA). He has noticed a similarly named option in more than one Claude product and is unsure which one the agreement includes.

Projects in chat are the covered one. In Claude Enterprise, they count as Eligible Services under versions of the BAA accepted after December 2, 2025.

The coverage applies to projects in chat only. Projects in other products are not covered, even if they are accessible in the organization. Being able to open a project elsewhere therefore tells Henrik nothing about its coverage. For ward work that he wants under the BAA, he should create the project in chat and confirm that the center accepted its BAA after that date.